Protocol behavior that has been adopted as independent of any transport should be consistent whichever Model Context Protocol (MCP) transport carries it. Where one binding does differ from another, the difference is stated explicitly and validated in two ways: through implementation evidence and through applicable conformance scenarios. This pair of expectations forms one of the three success criteria of the MCP Transports Working Group.